Shortening a long Claude API conversation in client code edits the history that earlier `thinking` blocks are checked against, and the shape of the cut determines the label. If whole turns vanish from the front, `prefix_diff.py` prints `messages[0..k] removed` and the pattern is `rolling_truncation`. If the opening message and latest turns survive while an older stretch disappears, the line is `messages[i..j] removed` (`messages[0]` untouched) and the pattern is `tail_kept`. Both have kind `blocks_removed`. If a shorter summary occupies the old stretch ahead of an unchanged tail, expect `messages[i..j] replaced by 1 message(s)`, kind `blocks_replaced`, pattern `compaction_summary`.